The `scripts/` directory of the `k12-lesson-plan-creation` skill (GitHub repository anthropics/k12-teacher-skills) holds the renderer scripts, including `render_all.sh`, which builds the Word documents. Claude is told to run the renderer but not to inspect it. The instruction reads "Do not open, cat, head, or grep the renderer scripts" and covers everything in `scripts/`. The stated reason is that `rendering/docx.md` fully specifies how those scripts behave.